In the Python SDK, `client.beta.agents.create()` connects a Claude Managed Agent (beta) to GitHub MCP through two pieces: an `mcp_servers` entry with the server URL and no auth, and an `mcp_toolset` naming that server. This `claude-opus-5-6` agent also enables the agent toolset with web tools off:

```python
agent = client.beta.agents.create(
    name="GitHub Agent",
    model="claude-opus-5-6",
    mcp_servers=[{
        "type": "url",
        "name": "github",
        "url": "https://api.githubcopilot.com/mcp/",
    }],
    tools=[
        {
            "type": "agent_toolset_20260401",
            "default_config": {"enabled": True, "permission_policy": {"type": "auto"}},
            "configs": [
                {"name": "web_fetch", "enabled": False},
                {"name": "web_search", "enabled": False},
            ],
        },
        {"type": "mcp_toolset", "mcp_server_name": "github"},
    ],
)
```

The OAuth credential arrives later, through a vault attached at session creation.